Mireille builds an internal refactoring assistant on the TypeScript Agent SDK. She wants her logs to show when file checkpoints reach the disk and which files did not make it. Her first idea was to watch folders herself, but the SDK already reports this.

`SDKFilesPersistedEvent` is emitted when file checkpoints are persisted to disk. It has `type: "system"` and `subtype: "files_persisted"`. The `files` array holds entries of `{ filename, file_id }`, the `failed` array holds entries of `{ filename, error }`, and `processed_at` is a string. The event also carries `uuid` and `session_id`.

```typescript
import { query } from "@anthropic-ai/claude-agent-sdk";

for await (const message of query({ prompt: "Rename the helper functions" })) {
  if (message.type === "system" && message.subtype === "files_persisted") {
    for (const f of message.files) console.log(message.processed_at, f.filename, f.file_id);
    for (const f of message.failed) console.error(f.filename, f.error);
  }
}
```